While testing a code-review bot, Hamid turned off automated review so that planning-stage calls would come to his approval function. Claude still listed a directory and fetched a documentation page without his function being called, and he wonders whether the setting failed.

The setting can be working correctly. In the Claude Agent SDK's `plan` permission mode, two kinds of call run without reaching the `canUseTool` callback, the function that handles calls needing approval:

* A read-only shell command, such as `ls`
* A `WebFetch` call to a preapproved documentation domain

The result is the same whether the review by auto mode's classifier is on, off, or unavailable, so setting `useAutoModeDuringPlan` to `false` doesn't change it. To check the setting, Hamid can watch a `WebFetch` call to another domain that no allow rule approves, which reaches the callback when the review is off.